At Lindiwe's cleaning company, some timesheets come back with hours but no client site written beside them. Those hours were paid, and she wonders whether Claude will spread them across the other sites.

The job costing guidance in the payroll-prep skill, part of Anthropic's small-business plugin, handles them differently. When a business tracks labor to jobs, wages expense is allocated by the job hours captured on timesheets. Hours with no job assigned go to unallocated labor, and they go there visibly, so that the owner can see how much is drifting into it.

The skill's Books Sync reference adds that a large unallocated bucket is itself worth reporting, so Lindiwe should hear about it if hers is large. The confirmation after posting shows both amounts, as in the skill's example line: "USD 7,210 allocated across four jobs, USD 2,630 unallocated."